**Is there anything past prompt engineering and guardrails for a complicated support queue, or is that the ceiling with Claude?**

It isn't the ceiling. For complex ticket-routing scenarios on the Claude API, three further strategies can improve performance, and each suits a different situation:

1. **A taxonomic hierarchy of classifiers.** Arrange intents in a tree and classify level by level. Consider this at 20 or more intent categories.
2. **A vector database with similarity search.** Retrieve the most relevant examples for each ticket from a dataset of examples. This suits highly variable tickets.
3. **Explicit handling of expected edge cases.** Add instructions or examples to the prompt for cases such as implicit requests, dissatisfied customers and tickets that raise several issues.

These add to standard prompt engineering techniques and guardrails in a classifier such as one on `claude-haiku-5-5`.